Diego, a logistics coordinator, notices that Claude sometimes posts an additional message before it actually uses one of his connected services. He suspects a broken connection and considers setting it up again.

The extra message has an ordinary explanation. His conversation's Tool access setting, which controls how connectors (connected services) load, is on **On demand**. In that mode Claude searches for the right tool before using it, and the search adds one interaction. In exchange, the conversation is kept from hitting length limits when many tools are connected.

If Diego would rather skip the search in a particular chat, he can type "/", mouse over "Connectors," then "Tool access," and choose Always available. All of his connectors are then usable without extra steps, though they take more conversation space upfront.